Each quote from a solar installer's sales tool needs four attachments: a savings workbook with charts, a short pitch deck, an editable proposal letter, and a polished printable report. The developer is estimating how long four file generators would take to write.

Anthropic's pre-built Agent Skills cover those formats and are ready for immediate use:

* `xlsx` (Excel) creates spreadsheets, analyzes data, and generates reports with charts.
* `pptx` (PowerPoint) creates presentations, edits slides, and analyzes presentation content.
* `docx` (Word) creates documents, edits content, and formats text.
* `pdf` generates formatted PDF documents and reports.

In the Messages API, the developer lists each Skill's `type` and `skill_id` in `container.skills`, with those four identifiers as the `skill_id` values. The request must also include the code execution tool, whose container the Skills run in. These document Skills are on claude.ai too, but they are not available in Claude Code.